**Worked example: an alert for urgent mail from a boss**

A user of Anthropic's Email Agent Demo says, "notify me when boss sends urgent emails". The demo's listener-creator skill answers such a request with a listener, a TypeScript file that reacts to email events. Its template supplies the handler below, with `example@email.com` standing in for the sender's address.

```typescript
import type { ListenerConfig, Email, ListenerContext } from "../types";

export async function handler(email: Email, context: ListenerContext): Promise<void> {
  if (!email.from.includes("example@email.com")) return;

  const analysis = await context.callAgent<{ isUrgent: boolean; reason: string }>({
    prompt: `Is this email urgent?\nSubject: ${email.subject}\nBody: ${email.body.substring(0, 500)}`,
    schema: {
      type: "object",
      properties: {
        isUrgent: { type: "boolean" },
        reason: { type: "string" }
      },
      required: ["isUrgent", "reason"]
    },
    model: "haiku"
  });

  if (!analysis.isUrgent) return;

  await context.notify(`Urgent email: ${email.subject}\n${analysis.reason}`, {
    priority: "high"
  });

  await context.starEmail(email.messageId);
}
```

The handler receives an `Email` and a `ListenerContext` and returns `Promise<void>`; the types come from `"../types"`. Its first line is the basic sender filter, which ends the work early for mail from anyone else.

Classification comes second. The subject and the opening 500 characters of the body go to `context.callAgent()`, whose schema requires a boolean `isUrgent` and a string `reason`. The model is `"haiku"`, described by the skill as fast and cost-effective. A test such as `subject.includes("urgent")` is deliberately absent, since the skill regards keyword lists as brittle and prone to false positives and credits AI classification with better accuracy and adaptability.

Actions come last. `context.notify` accepts a priority of `"high"`, `"normal"` or `"low"`, and this alert uses `"high"`, with the returned reason included in the message. The handler then stars the email by its `messageId`.